While tidying an old policy, an administrator finds a line that a predecessor added and wonders whether developers still depend on it:

```
CLAUDE_CODE_ENABLE_AUTO_MODE=1
```

The line belongs to auto mode in Claude Code on sessions that use the Claude apps gateway, the self-hosted service between Claude Code and a model provider. Before v2.1.207, auto mode on gateway sessions required this setting, which could be delivered through the managed policy `env` block. That requirement applied to versions earlier than v2.1.207.

Auto mode is available on gateway sessions for supported models, and some of those models need particular Claude Code versions on the developer machine. Auto mode's server-side checks are available as well, since the gateway forwards what the upstream provider needs to check actions. Before deleting the line, the administrator should confirm which Claude Code versions developers run.